**Finding MCP configuration problems in a Claude Code plugin**

An entry in `.mcp.json` can be dropped silently at load, a `${user_config.*}` reference can be left undeclared, and a URL can be insecure. Claude Code 2.1.281 gave plugin authors a way to see all three, by adding MCP server checks that report them. The checks are part of this command:

```bash
claude plugin validate
```